Devon manages a janitorial business and writes well. His plan for an agency bid is to polish the narrative first and gather the attachments at the end.

The grant-rfp-writer skill in Anthropic's small-business plugin tells Claude to reverse that order and build the compliance matrix before writing any prose. A compliance matrix lists every requirement in the solicitation, maps each one to a section of the response, and gives each a status.

The skill's gotchas file gives the reason: a missing required form scores zero regardless of how good the narrative is. Evaluators are usually required to reject such a submission rather than allowed to overlook the gap. For Devon, that means going through the solicitation first, recording each requirement, noting where in his response it will be met, and marking its status. The narrative gets written after that matrix exists.